**Why do users have to sign in to a plugin's server twice?**

*A colleague signed in to our plugin's MCP server for chats in Claude Desktop on 3P, then switched to Code and was asked to connect again. Is something broken? I expected one login to cover everything.*

Nothing is broken. When a plugin's remote MCP server requires OAuth, each user of Claude Desktop on 3P signs in two times: once for **Code**, and once for the rest of the app. The route is the same in both places: open **Plugins**, select the plugin, and find the server's row under **Connectors**. The sign-in outside Code covers tasks, chats, and scheduled tasks in the Claude tab on that device, while the one in Code covers local Code sessions.